Locating an Access Transparency event inside an organization's transparency log, the beta append-only and signed record of such events, takes the event's position, counted from zero. An `anthropic_access` activity on the Compliance API Activity Feed supplies this integer, for example `41`, if the event has a leaf; an event without a leaf omits the field entirely. The position is stored in `transparency_log_leaf_index`.